The `/legal-clinic:client-intake` skill, part of the legal-clinic plugin for law school clinics in Anthropic's anthropics/claude-for-legal repository, outputs a formatted case summary. The summary carries an AI-assisted label, verification prompts and supervision routing, and it is written for the student to analyze and the professor to review. The skill does not decide whether the clinic accepts the case. It assigns that to the student's analysis and the professor's judgment, stating: "Claude accelerates the information-gathering and structuring, not the lawyering."